**Is there one rule of thumb for which failed customer token refreshes leave the refresh token intact?**

Ask whether the token reached `auth.claude.com` and was used. For Linked billing, a beta feature of Claude Platform OAuth, these failures are harmless:

- The request never got to the server, a connect timeout included. The token wasn't sent, so send it again later.
- `429`, or a `503` refusal (a `retry-after` header plus top-level `"type": "error"` in the body). Nothing was revoked; wait, then resend.
- Any other `4xx` except `invalid_grant`. Nothing was revoked; fix the cause, then resend.

Other `5xx` responses, a network drop after sending, a read timeout and `invalid_grant` fall outside this list. Each follows stricter rules, and a used token that arrives again after 30 seconds ends the customer's connection.